Priya has joined a .NET team and been asked to draw up an inventory of every Anthropic library the company might depend on. She opened the anthropics/anthropic-sdk-csharp repository expecting one library and could not tell how many names belonged in her spreadsheet.

The answer is seven. That repository is a workspace, meaning a single repository holding several Anthropic C# SDK packages. Priya's rows are:

- `Anthropic`, the core Anthropic SDK
- `Anthropic.Bedrock`, the Bedrock provider
- `Anthropic.Foundry`, the Foundry provider
- `Anthropic.Vertex`, the Vertex AI provider
- `Anthropic.Aws`, the AWS provider
- `Anthropic.GoogleCloud`, the Google Cloud provider
- `Anthropic.Mcp`, the MCP helpers

One package is the core, five are providers named for a platform, and one supplies helpers for MCP, an open standard. Since every package keeps a changelog of its own, Priya adds a column pointing to each package's version history.